**Q: How could Anthropic separate my customers' Claude API traffic unless I hand over their identities? I figured user profiles were a kind of customer registry.**

Identities aren't required. You can create and use Claude API user profiles without sharing identifying information about your end customers, the customers who use Claude through your product or platform. The separation works through an ID: when you create a profile for an end customer, Anthropic gives it an opaque ID that holds none of the details you provide, and you send that ID with every request you make for that customer. That lets Anthropic tell one end customer's traffic apart from other customers' traffic and from your own usage.